**What grays out a connector tool for a Custom-role member**

Two situations leave a connector tool grayed out for a Claude Enterprise member whose role is "Custom." In the first, the organization-wide tool policy blocks the tool, and no custom role grant of any level can lift that. In the second, the policy permits the tool but even the most permissive of the member's custom roles sets it to "Blocked." Both cases produce the same limit on the member's personal approval options, an effective ceiling of "Blocked."